`client.messages.create` in the Anthropic Python SDK is called a second time to continue a Claude API turn that stopped with `pause_turn`, the stop reason for a paused server-side tool loop. The new `messages` list holds the original user message and the paused content as an assistant message, and `tools` repeats the first request. Below, `response` is the first reply and `user_message` is the user message that produced it.

```python
if response.stop_reason == "pause_turn":
    messages = [
        user_message,
        {"role": "assistant", "content": response.content},
    ]
    continuation = client.messages.create(
        model="claude-opus-5-6",
        max_tokens=4096,
        messages=messages,
        tools=[{"type": "web_search_20250305", "name": "web_search", "max_uses": 10}],
    )
```